The identity source is the setting in Claude's Enterprise-managed auth (Team and Enterprise plans) that determines who signs a member in to a connector. It has two values: IdP-managed, where the organization's identity provider signs the user in, and Claude-issued (beta), where Claude does. Each connector uses one identity source at a time. An admin can switch a connector to the other source later on the same setup screen.